**Allowing Artifacts, Design and Slides in Claude Desktop (Beta)**

Administrators control whether Artifacts, Design and Slides are allowed in Claude Desktop with one boolean each, and a list of strings covers design systems. All four settings were marked Beta when they entered the configuration reference with v7.37095.0 on 2026-11-24. Support in the app goes back further, to 4.16336.0 for the booleans and 5.11492.0 for the list. Artifacts use `artifactsEnabled`, Design uses `artifactsDesignEnabled`, Slides use `artifactsSlidesEnabled`, and the design systems array is `artifactsDesignSystemPlugins`.